**Describing a mod's tool and shaping its result**

A Claude Code mod, the extension code in a plugin, can hand Claude text and image blocks for a tool call by putting `content` in its `tool.run` answer, and can finish the turn afterwards with `isEnd`. It can also mark a tool as read-only, concurrency-safe, destructive or code-running, and supply a search hint, a when-to-use line and a display title. Those are traits of tools made with `$.tool.register`. Version 2.1.333 added all of this on November 30, 2026.